**Our HTTP wrapper attaches beta headers per call. For Claude message threads, which calls need one, and what's the value?**

All the calls that belong to the thread need it. Message threads, the Messages API beta that keeps a conversation on the server so later requests send only new messages, use this header:

```
anthropic-beta: message-threads-2026-08-12
```

Attach it to the request that creates the thread with `"thread": {"type": "create"}`, to each request that continues it with `"type": "continue"`, and to the new create request you send when replaying a lost thread. Setting it once on the opening request does not cover the later turns. In a wrapper like yours, a simple rule is to add the header whenever the `POST /v1/messages` body contains a `thread` field.